**Each chat turn shows up in our tracing backend as an unrelated Claude request. How can I group the turns of one chat? I was thinking of tagging them with the user's email.**

Use a conversation ID, but not the email. In the Anthropic Python SDK, `conversation_id` in the `open_telemetry` option fills the OpenTelemetry span attribute `gen_ai.conversation.id`. Give every request in a multi-turn conversation the same value and your backend can group them:

```python
conversation = client.with_options(
    open_telemetry={**client.open_telemetry, "conversation_id": "conv_sky_0001"}
)
```

Send that conversation's requests through `conversation.messages.create()`. The spread of `client.open_telemetry` is needed because `with_options()` replaces the whole option.

The ID is exported even in `metadata_only` mode, which otherwise omits prompts and responses, so it must not contain user data. These spans are in beta.